CloudFormation and Terraform setups from Anthropic are single-key setups. When you use Anthropic's CloudFormation template or Terraform file to prepare an Amazon S3 bucket as customer-owned storage for Enterprise Frontier Safeguards (beta) on Claude Platform, the IAM roles are configured for one encryption key, and neither tool has a supported way to use a different one. A procedure for moving an S3 bucket to another key does exist, but it applies to IAM roles that you created with your own tooling.